Testing a warehouse onboarding assistant, a developer adds `cache_control` to a Messages API request, sends it once, and finds it no quicker than before. He sends the identical request a minute later and it is processed faster. He suspects a flaky setting.

This matches how prompt caching works on Claude Platform. When a request arrives with caching enabled, the system checks whether the prompt prefix, up to the cache breakpoint (the point that marks the end of the cached portion), is already cached from a recent query. If it is, the cached version is used, reducing processing time and cost. If not, the system processes the full prompt and caches the prefix once the response starts. His first call found nothing to reuse, so it handled everything and wrote the entry. The second call fell within the default 5-minute lifetime and could read it.